Forest plots are the display that Anthropic's clinical-trial-protocol skill (anthropics/healthcare repository) specifies for subgroup results. Each subgroup's treatment effect estimate, expressed as a mean difference, odds ratio (OR) or hazard ratio (HR), appears with its 95% confidence interval, and the overall treatment effect is shown for comparison. The subgroup analyses are not adjusted for multiplicity and carry a risk of false positives. They are reported among the exploratory analyses, clearly labeled as exploratory, with limitations acknowledged.